Aboard a cruise line's app, a single Claude support chatbot fields shore excursion bookings, cabin maintenance, dining reservations, loyalty points and lost luggage. The developer has already optimized the prompt and added tools, yet the jobs have very little in common with each other.

When a chatbot handles incredibly varied tasks, a separate intent classifier is worth considering. The classifier routes the customer's initial query. The developer creates a decision tree that passes queries through the classifier and on to specialized conversations, each with its own set of tools and its own system prompt. A message about a dripping shower would go to the maintenance conversation, and one about a snorkeling trip to excursions.

The method has a cost: it requires an additional call to Claude, which can increase latency. The Claude cookbook has a classification guide at https://platform.claude.com/cookbook/capabilities-classification-guide.